Every Monday, an automated job in Priya's sales project produces a pipeline summary. She works in the project daily and its old chats are all there, but the Monday runs from several months ago have vanished.

This is how automatic deletion of idle sessions treats runs of scheduled tasks in Claude Desktop on third-party (3P). From version 20.10192.0, use of a project keeps its chats and tasks until nobody has used the project for the retention period. Runs are the exception: the app deletes each run by the run's own idle time, also while the project is in use.

The rule changes where project chats are on. In that case the runs stay with the project's other tasks instead of expiring one by one. Since a deleted session can't be recovered, Priya should save any summary that she needs in the project's folders, which the app keeps.